Access is the second of the five Claude Enterprise rollout decisions, following Structure & Identity. It settles which surfaces and which connectors each group gets. A surface is a place where members use Claude. Because this reach is decided group by group, the Access decision depends on the groups already existing, which is why it cannot sensibly be made before the group structure has been defined.